**Getting rid of a finished session's transcript**

Deletion by you is what ends the life of a transcript; until then it persists. The reason is that Claude Managed Agents (beta) keeps sessions as stateful resources. The session endpoint, `/v1/sessions`, shares its data-handling status with `/v1/agents` and `/v1/environments`. None of the three is HIPAA eligible, and zero data retention (ZDR) is unavailable for them unless you run self-hosted Managed Agents under Legacy ZDR.